One topic of the Code with Claude session on teaching agents to learn from your team is how to write skills for agents. According to the session's page on claude.com, the skills in question are ones that teach agents how to think, and the page sets this in explicit contrast to skills that tell agents what to do.